**Zoom data access request file: which endpoint gives the download link?**

`GET /data_requests/files/{fileId}/url`. In the Zoom Accounts API this call gets the download link for a data access request file, and its operation ID is `DownloadfilesfromDataRequest`, with lowercase "files" and "from".

```
GET https://api.zoom.us/v2/data_requests/files/{fileId}/url
```

Note that the path takes a `{fileId}` and sits under `/data_requests/files`, whereas the other four Data Requests operations sit under `/data_requests/requests`. One of those, `GET /data_requests/requests/{requestId}`, lists the downloadable files for an export data request. The endpoint is inventoried in the Accounts reference of the Zoom plugin's rest-api skill, part of Anthropic's knowledge-work-plugins repository.